The Omega Point connector for Claude, which lets Claude run the risk and performance analytics of the Omega Point investment intelligence platform, exposes five tools. Its Claude marketplace listing gives their names in this order:

```
describe_tool
list_tools
list_write_tools
run_tool
run_write_tool
```

Two of the names begin with `list_`, two begin with `run_`, and one begins with `describe_`.